**Fifteen minutes as a suggested wait**

Fifteen minutes, followed by escalation to the team's escalation handle, is the default that Anthropic's oncall-kit proposes for an unacknowledged page-severity finding. The team picks the real duration and the escalation ladder, and until it does, Claude in this kit sends no re-ping by itself. Only a person's explicit "ack", "on it" or designated reaction stops the clock; bot messages, alert traffic and passive emoji leave it running. These rules belong to the escalation timeout question in the Interview phase of the `oncall-setup` skill.